# Troubleshooting entry: Claude Code on Amazon Bedrock behind a TLS-inspecting proxy

A corporate network that inspects TLS traffic can cause a sign-in loop or certificate failures for Claude Code on Amazon Bedrock. The two problems have separate fixes.

## Browser sign-in tabs keep opening

**Cause.** With AWS SSO, a corporate VPN or TLS inspection proxy can interrupt the browser sign-in. A later request finds the credentials still expired, so Claude Code re-runs the `awsAuthRefresh` setting, and another tab opens.

**Fix.** Delete `awsAuthRefresh` from your Claude Code settings file. Then sign in from the shell before launching, using your own AWS profile name:

```bash
aws sso login --profile=your-profile-name
claude
```

## `unable to get local issuer certificate`, or models shown as `unreachable`

**Expected behavior.** Claude Code applies your CA certificate store configuration to its AWS requests. These include model discovery, token counting, the STS and SSO role-credential calls that resolve your credentials, and the setup wizard's credential verification and model checks. A corporate root certificate in the OS trust store or the `NODE_EXTRA_CA_CERTS` bundle needs no Bedrock-specific setup for them.

**Cause.** Older versions behaved differently:

- Before v2.1.260, the CA configuration reached these requests only when they went through a configured proxy. On a direct connection they trusted only the runtime's default certificate store.
- Before v2.1.261, the credential lookup behind the wizard's model checks, with the **Use credentials already in my environment** option, still trusted only that default store.

When the proxy's root certificate was only in the OS store, the affected requests failed with the issuer error or the wizard marked models `unreachable`, while inference requests succeeded.

**Fix.** Update Claude Code to v2.1.261 or later.